**Resending a refresh token: safe and unsafe cases**

Whether to resend depends on what came back. In the beta sign-in with Claude feature, a response that delivered a replacement `refresh_token` makes the old one off limits, because reusing it might end the app's newest tokens as well. Keep just one refresh in flight. If the outcome was a 5xx, a 429, or nothing, send the same token again after honoring any `retry-after` delay. Should the first attempt have completed after all, the person must sign in again, which the app learns from `invalid_grant`.